**Q: I thought the WebMCP Evaluator plugin came with just one tool, the one that does the evaluation. Is that all it has?**

There are three tools, not one. The Claude marketplace listing for WebMCP Evaluator, a plugin that reviews one public HTTPS page and produces a build plan for making it ready for AI agents, names these:

- `evaluate_webmcp`
- `get_credits`
- `reload_credits`

These are the plugin's own tools. They are separate from the registered tools and recommended tools that appear inside a build plan, which refer to WebMCP tools that the reviewed page already registers or should add.